Before writing any code for a customer-support chatbot, a developer at a bicycle retailer wants to see one real Claude response and learn which fields his parser will handle.

With Anthropic's `ant` CLI installed and authenticated, a single command calls the Messages API:

```bash
ant messages create \
  --model claude-opus-5-6 \
  --max-tokens 1024 \
  --message '{role: user, content: "Hello, Claude"}'
```

The output is the full API object, which makes it useful for inspecting the response shape:

```json
{
  "model": "claude-opus-5-6",
  "id": "msg_01YMmR5XodC5nTqMxLZMKaq6",
  "type": "message",
  "role": "assistant",
  "content": [
    {
      "type": "text",
      "text": "Hello! How are you doing today? Is there something I can help you with?"
    }
  ],
  "stop_reason": "end_turn",
  "usage": { "input_tokens": 27, "output_tokens": 20 /*, ... */ }
}
```

The reply text sits inside `content`, while `usage` reports input and output token counts.